"Claude sign-in only" marks Claude for M365 span attributes that are sent only when users sign in with a Claude account or a Claude for Government sign-in. Two exceptions apply. Members who sign in through the Enterprise Admin Console also get `user.email`, `user.bucket`, and `user.account_uuid`, and no other attribute with the mark. Claude for Government sign-ins never get `org.rate_limit_tier`, the subscription tier.